Executive assistants at a manufacturing company want Claude to schedule meetings and send mail for them. Leila, who runs the device fleet, would like everyone else's computers to stay limited to reading.

The remote Microsoft 365 connector in Claude Desktop on 3P supports this split by device. Leila prepares two versions of the `m365` entry in `managedMcpServers`. The version for most devices sets each write tool to `"blocked"` in `toolPolicy`, for example `outlook_send_mail` and `outlook_create_event`. The version without the blocks goes to the assistants' devices through her device-management tool.

The split follows the machine rather than the person. Blocks don't alter the scopes approved in Microsoft Entra, so any user on a device without the block can still take write actions. Leila adds an Entra control to limit accounts: she revokes the write scopes for the tenant, then grants them user by user to the assistants.